**Working inside spreadsheets and slides**

*Every month I copy numbers out of Excel into a chat, copy the results back, and then rebuild everything as slides. Can Claude work in those programs directly?*

It can, through two products. Claude in Excel works within Excel and provides AI-powered formulas, data analysis and chart creation. Claude in PowerPoint generates and edits slide decks directly inside PowerPoint. For your monthly routine, Claude in Excel fits the first half, where you write formulas, analyze the numbers and create charts. Claude in PowerPoint fits the second half, whether you're generating a new deck or editing an existing one. In both cases the work happens in the application itself instead of a separate chat window.